An agent at a print shop drives an old order-entry application by screen and mouse. After an upgrade to Claude Fable 5.2 on the Claude API, it stops with a 400: `does not support tool types: computer_20251124`.

The computer-use tool `computer_20251124` is refused by Claude Opus 5.6 and Claude Sonnet 5.6, by Claude Opus 5.5 on the Claude API, and by Claude Fable 5.2 and Claude Mythos 5.2 anywhere except Amazon Bedrock. In those cases the replacement is the computer toolset:

```json
{ "type": "computer_toolset_20260801" }
```

It goes out with no beta header, no `name` and no display size. Swapping the definition is only part of the job: the agent loop, the code that executes what Claude asks for, must be updated to handle member tool calls, meaning calls to the individual tools in the toolset.